Reading a logged request from a game studio's level-validation agent on Claude Opus 5.6, a developer finds three one-turn notes and asks which ones the model received.

```json
[
  { "role": "user", "content": "Validate level 4." },
  { "role": "assistant", "content": [
    { "type": "thinking", "thinking": "", "signature": "..." },
    { "type": "tool_use", "id": "toolu_01", "name": "load_map", "input": {} }] },
  { "role": "user", "content": [{ "type": "tool_result", "tool_use_id": "toolu_01", "content": "..." }] },
  { "role": "system", "clear_at": "next_user_message", "content": "Check spawn points." },
  { "role": "assistant", "content": [
    { "type": "thinking", "thinking": "", "signature": "..." },
    { "type": "tool_use", "id": "toolu_02", "name": "load_spawns", "input": {} }] },
  { "role": "user", "content": [{ "type": "tool_result", "tool_use_id": "toolu_02", "content": "..." }] },
  { "role": "system", "clear_at": "next_user_message", "content": "Check spawn points." },
  { "role": "system", "clear_at": "next_user_message", "content": "The editor restarted." }
]
```

These are turn-scoped system messages, in beta in the Claude Messages API with the header `mid-conversation-system-clear-at-2026-08-21`. Each reaches the model only until a later user message exists. The tool results at `messages[5]` are such a message, so `messages[3]` is cleared. It remains in the array, which leaves the conversation before the thinking block in `messages[4]` unchanged. Nothing from the user follows `messages[6]` or `messages[7]`, so both render, in that order.